Who chooses the API version of a Claude request on Amazon Bedrock's `bedrock-runtime` endpoint depends on which of two routes the code takes. With the latest Anthropic client SDK, `2026-10-21` is sent by default. With an AWS SDK calling `InvokeModel`, that default never comes into play, because the developer writes `anthropic_version` into the body. One AWS SDK for the second route is Boto3, needed at version 1.28.59 or newer:

```bash
pip install "boto3>=1.28.59"
```